An AI assistant that needs to reach its user can send a message to the user's inbox and to the user's phone, or put a question to them and wait until the answer arrives. According to the Claude marketplace listing for the Mailopoly plugin, which calls Mailopoly the place "where your agents meet", these actions go through the Mailopoly Switchboard.